**Turned thinking off in Claude Code, and now my effort setting throws an error. Aren't those independent?**

Not always. An effort level can be unavailable while thinking is turned off, and Claude Code then reports a request error in one of two wordings:

```
Effort '<level>' isn't available with thinking turned off on this model
effort '<level>' is not supported when thinking is disabled
```

In both, `<level>` is the effort level that can't be used in that state, and the first wording ties the restriction to the model in use. The conflict is between that level and disabled thinking. It is separate from an organization's effort limit, which shows a message beginning `Your organization limits effort for <model>`.